**Troubleshooting: an agent eval's scores do not track the model**

These entries cover a coding agent that calls the Claude API and is scored by an eval harness.

**Scores change when cases are shuffled.** Order dependence points to shared state. Check what survives between trials: files on disk, database rows, git history, environment variables, cached results. One case's side effects may be altering another's score, or the agent may be reading hints from an earlier run. Give every `(case, rep)` trial, one repetition of one case, its own fresh environment.

**Two runs of the same configuration disagree.** Search the setup for variance that has nothing to do with the system under test. The usual sources are random calls with no seed, unordered iteration whose output reaches the model or grader, timestamp-dependent paths, and stochastic simulators lacking a fixed seed. Pin the seeds and sort anything whose order matters. Run with the sampling parameters you intend for production.

**One case fails for every variant.** Confirm that the environment has what the task needs: dependencies, fixtures and reachable services. If a package is simply missing, the case measures the environment. Find out first whether the gap is a deliberate obstacle that the agent is meant to face, because that is a different situation from an incomplete setup.

**The agent seems unable to finish hard cases.** The limit may lie in the scaffold, the tools and control code wrapped around the model. A missing tool, a tight step budget, a retry policy that gives up early, or a template that drops context each resembles a capability gap from outside. Where practical, change the scaffold while holding the model fixed, or change the model while holding the scaffold fixed, to see which layer the result belongs to.